An aquarium care app lets Claude log water changes by calling a tool that takes a tank name and a number of liters. Its developer expected the call to arrive as a C# object with `Tank` and `Liters` properties, and neither property exists.

In beta responses from Anthropic's C# SDK, a tool call is a `BetaToolUseBlock`, and its arguments are untyped. Once `TryPickToolUse` succeeds on a response block, `Input` is an `IReadOnlyDictionary<string, JsonElement>`. Each argument is looked up by its key and then extracted with the matching `JsonElement` method: `GetInt32()` for an integer and `GetString()!` for a string.

```csharp
foreach (BetaContentBlock block in resp.Content)   // resp is a BetaMessage
{
    if (block.TryPickToolUse(out BetaToolUseBlock? tu))
    {
        int liters = tu.Input["liters"].GetInt32();
        string tank = tu.Input["tank"].GetString()!;
    }
}
```

The keys `liters` and `tank` are this app's own argument names.